**Where to find production-shaped Agent SDK references**

A developer planning a real agent with the Claude Agent SDK may want reference implementations shaped like production code to work from. Anthropic's Agent SDK workshop points participants to such a set as one of three places to start once its Python exercises are done. These references are called the cookbook agents. To reach them, open the GitHub repository anthropics/claude-cookbooks and go to its `claude_agent_sdk` directory on the `main` branch.